No Claude Console setting, and no `anthropic-dangerous-direct-browser-access` header, clears one particular failure of browser requests to the Claude API. The response is a 401 `authentication_error` whose message opens with `CORS requests are not allowed for this Organization`, and the credential that was sent is valid. The cause is an organization or workspace setting that blocks browser requests, for example HIPAA readiness or legacy zero data retention (Legacy ZDR).